Hannah does chargeback accounting at a consultancy. Her script looks up each usage row's cost code by the exact key she sent and sometimes finds nothing. She is reading `group.tags` from the Claude API's Get Token Usage By Dimension endpoint (`GET /v1/organizations/analytics/usage`). This field holds the row's value for each tag in `group_by[]`, nested under the tag's namespace:

```json
{"claude_project": {"cost_code": "CC4410"}}
```

Tag keys match ignoring case, so the key in a row can differ in case from the key she sent. Her lookup should be case-insensitive too. Two kinds of null also need handling: an individual value is null for usage with no value for that key, and the whole `tags` field is null unless a tag is in `group_by[]`.

The beta endpoint requires a `read:analytics`-scoped API key or an Admin API key and is unavailable to organizations with HIPAA readiness enabled.